`/phone/sites/{siteId}/settings/{settingType}` is where the Zoom Phone API manages an individual setting of a phone site. The path names both the site and the setting type. According to the Zoom Phone endpoint inventory in the partner-built Zoom plugin for Claude, four methods apply to it: one reads a setting, one adds a setting, one updates a setting and one removes a setting.

```
GET    /phone/sites/{siteId}/settings/{settingType}   getSiteSettingForType
POST   /phone/sites/{siteId}/settings/{settingType}   addSiteSetting
PATCH  /phone/sites/{siteId}/settings/{settingType}   updateSiteSetting
DELETE /phone/sites/{siteId}/settings/{settingType}   deleteSiteSetting
```